Five jobs are divided among five skills in one Claude marketplace plugin. Visual styling of Workday data belongs to `using-workday-design`, and HR questions go to `workday`. Messages to an already selected agent are handled by `workday-agent-dialogue`, the personal onboard card by `workday-onboard`, and sessions that cannot read MCP (Model Context Protocol) resources by `workday-tools-only`. Together they make up the skills included in Sana from Workday.